The effort parameter on the Claude Platform governs how much thinking, tool calling, and self-verification a model does. Its default on the Messages API is not the same for every model: Claude Opus 5.5 defaults to `medium`, while Claude Sonnet 5.5 and Claude Fable 5.2 default to `high`. Lowering effort usually reduces cost per task and often speeds up the work. The accuracy given up in exchange depends on the task and on the model.